`anthropic.claude-haiku-4-5` is how the `bedrock-mantle` integration of Amazon Bedrock identifies Claude Haiku 4.5. The `bedrock-runtime` integration names that model `anthropic.claude-haiku-4-5-20251001-v1:0`, preceded by an inference profile prefix of `us.` or `global.`. Migrating to Claude Platform on AWS means rewriting model IDs like these, and in this example both forms turn into the same plain string, `claude-haiku-4-5`.